An antibody scientist new to computational design sees small designed proteins outscoring real, proven binders and asks how far such a screen can be trusted.

Binder Gauntlet, a skill in Anthropic's anthropics/life-sciences repository, publishes back-tests in `backtests.md` to set expectations. Its guide reports what a three-program screen did on the target PD-L1:

- It kept all thirteen public negatives below 0.25.
- It found natural and engineered PD-1.
- It missed the binding domains of three of the four marketed anti-PD-L1 antibodies tested.
- It could not tell a micromolar partner from a picomolar one.

The guide says to expect designed helical miniproteins to score above real binders on this screen, because of how they are built. It advises reading one's own validation dossier, the `dossier.md` file that a run produces, against these results.